`delivery.secret` is the webhook secret in SEP-3415, the Events Extension proposal for the Model Context Protocol (MCP), created 2026-10-05 with status Final. The client supplies it in the subscribe request, it is REQUIRED, and each subscription has its own. Two alternatives were passed over. A per-subscription secret generated by the server creates a write-back race after subscribe, and a per-endpoint secret needs an out-of-band registration step. A client-supplied, per-subscription value has neither problem.